Three permissions in the Zoom plugin's classic OAuth scopes reference (`anthropics/knowledge-work-plugins`) carry a description but no list of associated APIs. Viewing the AIC archive files of all users belongs to the Zoom AIC scope `aic_archive:read:admin`. Viewing Dialer belongs to `dialer:read:admin`, and managing Dialer belongs to `dialer:write:admin`; both are grouped under the Zoom Auto Dialer heading. The reference is based on Zoom's developer documentation.